**`id_token` in the sign-in with Claude token response**

`id_token` is the field of the token response that holds the ID token, a signed JWT with claims about the person who signed in. For signing in with Claude, a beta service on Claude Platform, no other response field identifies the person. The field is conditional: it is returned only when `scope` includes `openid`. A sign-in requested with the scopes `openid email`, for example, produces an `id_token`.